To try out a new log consumer, the developer of a crossword clue generator on the Claude Messages API sends a few edgy test prompts, hoping a safety check will fire and leave an audit entry behind. Days later, nothing has arrived.

The consumer reads Access Transparency, a feature for eligible customers that records views of covered content by Anthropic personnel as `anthropic_access` events on the Compliance API Activity Feed. A safety classifier running on the organization's traffic is automated processing, and automated processing writes no `anthropic_access` event. One appears only if a human reviewer at Anthropic subsequently views the content. The silence therefore doesn't indicate a broken consumer.

A separate type, `cmek_preserve`, is written when content is preserved, whether a human reviewer or an automated safety pipeline initiated it, so the consumer should accept that type too.